The maintainer of a travel-planning chatbot wants the model to work harder on a complex itinerary turn and less on small talk, without losing the cached conversation on the Claude API. She is also nervous about a cleanup commit that writes the `effort` setting out explicitly.

The cleanup is safe if the value is the model's default: setting `effort` explicitly to the default is the same as omitting it, and the prompt cache is unaffected. Changing top-level `effort` between requests is different and should be treated as starting the cache over. For turn-by-turn adjustment, the option is a per-message effort change. It keeps the cache only where both the model and the `thinking` setting her code sends accept it. Elsewhere the request returns a 400. She should check that combination on Anthropic's Per-message Effort page before shipping.